**Does `mcp_servers` cover every MCP use case?**

We already use the Claude API's `mcp_servers` parameter, so I assumed the MCP helpers in the Anthropic TypeScript SDK were redundant. Now I have a server running locally, plus some prompts on it. Same approach?

**Answer:** The two serve different needs. With `mcp_servers`, Claude connects directly to remote Model Context Protocol (MCP) servers. It is the right choice when a server is reachable by URL and tools are all you need from it.

Your new case calls for the TypeScript SDK's beta helpers: `mcpTools`, `mcpMessages`, `mcpResourceToContent` and `mcpResourceToFile`, from `@anthropic-ai/sdk/helpers/beta/mcp`. Choose them for local servers, for MCP prompts or resources, or when you want more control over the connection.